Risky or irreversible actions call for a confirmation step that the developer maintains, and that step should stay in place after an agent is prompted to be more persistent. The reason is that Claude Fable 5.2 asks less often once its system prompt tells it to avoid unnecessary stops and work through ordinary obstacles such as timeouts. The prompt with this effect is Anthropic's suggested "Finishing work" text, so pair it with your own check before such actions run.